A logistics startup keeps a shared library of tool definitions for its shipment-tracking agents. Every definition contains this line:

```json
{ "allowed_callers": ["code_execution_20260120"] }
```

One service now declares the code execution tool as `code_execution_20260521`, and an engineer starts writing a script to rewrite the whole library so that the strings match.

The rewrite is unnecessary. In programmatic tool calling on the Claude API, where Claude's code calls your tools from a sandboxed container, `allowed_callers` names the contexts that can call a tool. It accepts both `"code_execution_20260120"` and `"code_execution_20260521"`, and the two are interchangeable. A request declaring either code execution tool version satisfies a tool that lists either caller. The upgraded service can therefore use the old definitions unchanged, and a service still on `code_execution_20260120` can use a tool that lists `"code_execution_20260521"`.